# Five mistaken beliefs about EFS customer-owned storage

Enterprise Frontier Safeguards (EFS), which is in beta, offers customer-owned storage: a workspace's Sealed Safety Data is kept in a bucket in your own cloud account. Each belief below about an Amazon S3 bucket sounds reasonable and is wrong.

**"A status of `active` means data is landing in my bucket."** In the Admin API, `available` means that activation passed every check and the bucket can be attached. `active` means that an attach request succeeded. Neither `active` nor a read of the workspace tells you whether the attach has taken effect.

**"Attaching through the API handles human review for me."** EFS needs Anthropic Human Review off, with your own team reviewing the workspace's Safety Cases. A save in the Claude Console switches it off, which can take up to 2 hours. An Admin API attach alone leaves it as it was, so the request should also set `inference_data_privacy.human_review` to type `disabled`.

**"If I attach under the wrong organization, I can redo it."** The first attach that succeeds ties the bucket, its name, its KMS key, and its IAM roles to the organization behind your key or token. Choosing the bucket for a workspace in the Claude Console also creates a tie. Treat it as permanent, and verify the organization first.

**"To change buckets, detach the old one and then attach the new one."** Detaching first can send new Sealed Safety Data to Anthropic-managed storage. Register and activate the new bucket, then attach its ID directly. Update `transcripts_storage` in that same request if it names the old bucket.

**"A customer-managed key is mandatory."** It is optional for these workspaces. Anthropic does strongly recommend one, so look at what it adds beyond the bucket's own KMS key before you decide.